**Q: I'm iterating over `query()` in the TypeScript Claude Agent SDK and want to restore files the moment my validation fails. Where does the rewind call live?**

It's a method on the object that `query()` returns, so keep that object in a variable and call `rewindFiles()` on it inside the `for await` loop, followed by `break`. The options must enable file checkpointing and pass `replay-user-messages`, which delivers the checkpoint UUIDs of your prompts. Swap the undefined `yourRevertCondition` for your validation check.

```typescript
import { query } from "@anthropic-ai/claude-agent-sdk";

const response = query({
  prompt: "Refactor the authentication module",
  options: {
    enableFileCheckpointing: true,
    permissionMode: "acceptEdits" as const,
    extraArgs: { "replay-user-messages": null }
  }
});

let safeCheckpoint: string | undefined;

for await (const message of response) {
  if (message.type === "user" && "isReplay" in message && message.isReplay && message.uuid) {
    safeCheckpoint = message.uuid;
  }
  if (yourRevertCondition && safeCheckpoint) {
    await response.rewindFiles(safeCheckpoint);
    break;
  }
}
```